**Leaving one team out of prompt inspection**

A logistics company on Claude Enterprise sends employee prompts to its own AI security server through Inference hooks, the feature that holds each checked request for an allow or deny verdict before Claude processes it. The administrator wants the internal tooling team skipped and was about to hard-code their names into the server's rules.

Role exclusions handle this in settings. On the Inference hooks settings page in claude.ai, find **Who is inspected** and turn on **Limit by role**, the single switch behind that whole area. **Inspect** then starts on **Everyone except excluded roles**, and the roles to skip are chosen in the selector beneath it, labeled **Select roles to exclude**.

The list starts empty. Until the administrator adds a role, every governed request is still inspected, unless **Inspect** is set to **Only selected roles**.